While fixing a bug in a command-line tool, a backend engineer suspects that the file she is editing was written by a program. She wonders whether her hand-made fix will vanish the next time that program runs.

In the GitHub repository anthropics/anthropic-cli, home of the `ant` Claude Platform CLI, most of the command code is generated from the API spec. The contributing guide says that modifications to generated code will be persisted between generations, so her edit is kept when the code is generated again.

The guide attaches a warning. Such modifications may result in merge conflicts between manual patches and changes from the generator. Her patch can stay in place, but she should expect that it may collide with later output from the generator.